Before building a "rental started" step that unlocks a trip-extension tool mid-chat, the engineer behind a bike-share support bot checks which model production uses. It is Claude Sonnet 5.

That model lacks mid-conversation tool changes, the Claude API beta that adds or removes tools between turns through `tool_addition` and `tool_removal` blocks while the cached prefix survives. On Claude Sonnet 5, editing `tools` mid-conversation invalidates the entire cache, so using the feature means moving the bot to a supported model:

- Claude Sonnet 5.5 and Claude Sonnet 5.6
- Claude Haiku 5.5
- Claude Opus 4.8, Claude Opus 5, Claude Opus 5.5 and Claude Opus 5.6
- Claude Fable 5, Claude Fable 5.1 and Claude Fable 5.2
- Claude Mythos 5, Claude Mythos 5.1 and Claude Mythos 5.2

After the move, requests need the beta header `inline-tools-2026-09-15` or `mid-conversation-tool-changes-2026-07-01`. Bedrock Mantle and Vertex offer only the second.